Legacy Zero Data Retention (ZDR) arrangements carry a Batch API restriction that persists after a workspace moves to Enterprise Frontier Safeguards on Claude Platform. An organization with such an arrangement can't use the Batch API where Anthropic Human Review, Anthropic's review of automated safety findings, is off, and Enterprise Frontier Safeguards workspaces always have it off. Two alternatives exist: call the Messages API, or submit the batches from a workspace in which Anthropic Human Review is on.